A tag key is the category, such as `cost_code` or `team`, in a Claude Enterprise project tag (beta), and it must exist before any project can be tagged with it. An organization owner creates it in claude.ai on the tags page, https://claude.ai/admin-settings/tags, under **Organization settings**. After that, the organization's own system sets each project's value for the key through the Admin API.